"Get Pro annual plan" is the option on Claude's upgrade page that a monthly Claude Pro subscriber selects when moving to annual billing. Selecting it is not the last step. The next screen displays the annual price for review, and the subscriber then clicks "Confirm subscription" to complete the switch. The upgrade page itself is reached from Settings > Billing by clicking "Adjust plan."